**Could someone show me a complete curl command for deleting a memory from a Claude memory store on Amazon Bedrock? I'm unsure about the host and how to authenticate.**

For the beta Delete a Memory endpoint, send the request to `bedrock.$AWS_REGION.amazonaws.com` and sign it with AWS SigV4 credentials:

```bash
curl https://bedrock.$AWS_REGION.amazonaws.com/anthropic/v1/memory_stores/$MEMORY_STORE_ID/memories/$MEMORY_ID \
    -X DELETE \
    -H 'anthropic-version: 2026-10-21' \
    -H 'anthropic-beta: managed-agents-2026-04-01' \
    --aws-sigv4 "aws:amz:$AWS_REGION:bedrock" \
    --user "$AWS_ACCESS_KEY_ID:$AWS_SECRET_ACCESS_KEY" \
    -H "x-amz-security-token: $AWS_SESSION_TOKEN"
```

The `--aws-sigv4` option names your region and `bedrock`, `--user` supplies the access key ID and secret access key, and the `x-amz-security-token` header carries the session token. Set `$MEMORY_STORE_ID` to the `memstore_...` ID and `$MEMORY_ID` to the `mem_...` ID. This command has no `expected_content_sha256` query parameter, so it deletes the memory unconditionally.